Harvest reports from member farms are converted to JSON in a nightly batch at an agricultural co-op. Each item is marked `succeeded`, each is charged, and yet a few fields have no data the next day. The developer's Python `try`/`except` around live calls has never fired either.

The co-op uses structured outputs on Claude Opus 5.6, where a schema constrains the reply. On Claude Opus 5.6 and Claude Sonnet 5.6, output that never matches the schema comes back as a billed HTTP 200 with `stop_reason: "schema_enforcement_failed"`. A batch reports it as `succeeded`. The SDKs do not retry it and raise no API error, so the code must look for it:

```python
if response.stop_reason == "schema_enforcement_failed":
    failed_reports.append(report_id)  # discard this output
```

Amazon Bedrock differs: the same failure is a 400 there, or an `error` event on a stream.